**Small gaps on active LP positions between TRES and DeBank**

Different snapshot times in TRES Finance and DeBank mean that an active LP position will naturally show some discrepancy, and a minor one is expected. Such tokens are easy to find: each underlying token from an LP, staking or lending position gets its own row in a purple DeFi block, and the two amounts are compared only where TRES has position data. This handling comes from tres-asset-balance-validation, a skill in the TRES Finance plugin for Claude Code.